**Glossary of billing terms for server-side fallback**

**Server-side fallback.** A Claude Platform feature in which the API retries a refused request on another model and returns a single response. It is in beta, with the header `server-side-fallback-2026-07-01`, on two platforms: the Claude API and Claude Models on Google Cloud (Anthropic managed). The supported models are:

- Fable: `claude-fable-5`, `claude-fable-5-1`, `claude-fable-5-2`
- Mythos: `claude-mythos-5-1`, `claude-mythos-5-2`
- Opus: `claude-opus-5`, `claude-opus-5-5`, `claude-opus-5-6`
- Sonnet: `claude-sonnet-5-5`, `claude-sonnet-5-6`

**Answering attempt.** The attempt that answered the request. It is billed in every case.

**Partway decline.** An attempt that began writing output and then declined. This kind is always charged.

**Decline before output.** An attempt that declined without producing any output. It costs money only when the decline falls in one of the billed categories.

**Unbilled attempt.** Either an attempt that couldn't start or one that sticky routing skipped. Neither is ever charged.

**Sticky routing.** The behavior that skips the first model on later turns of a conversation when the request keeps the `fallbacks` field. It saves the cost of an attempt that would probably be declined.

**Fallback credit.** A credit that the API applies for you, with no action on your side. Look for it on the fallback attempt's entry in `usage.iterations`, where cache reads show up in place of cache writes. The amount can be zero, and a turn served through sticky routing gets no credit at all.